**Why did `edit` refuse a memory file while a shell redirect to the same path went through? Self-hosted Claude Managed Agents, store attached `read_only`.**

That is how `read_only` behaves in self-hosted sandboxes, which are in beta. Three controls enforce it:

1. The worker's `write` and `edit` tools refuse to write under the store's directory. This is the refusal you saw.
2. The worker never uploads anything from that directory.
3. The memory store endpoints reject write requests to that store made with the session's `secret` (`Secret` in C# and Go), the per-session credential that can come with a work item.

A command run through the `bash` tool touches the local copy directly, and none of the three controls blocks that. Your redirect changed the file in the sandbox, but the worker will not upload the change to the hosted store.